**Which IDs identify the membership to delete**

To say which service account leaves which workspace, a request to the Claude API puts two string values in the URL path. The service account's ID follows `/v1/organizations/service_accounts/`, and the workspace's ID follows `/workspaces/`. These values are the path parameters `service_account_id` and `workspace_id` of the DELETE endpoint named Remove Workspace From Service Account, which is part of the beta organization API.